Counting the third-party providers of Claude gives three: one from Amazon (Amazon Bedrock), one from Google (Google Cloud Vertex AI) and one from Microsoft (Microsoft Foundry). A fourth platform sits apart from them because Anthropic runs it directly and it offers same-day parity. The difference shows in features such as `inference_geo` for data residency, which is GA on this platform and unsupported on all three third parties. Its name is Claude Platform on AWS.